The BiggerPockets plugin for Claude includes a content search over BiggerPockets' investing library, which consists of forum discussions and blog articles. Users phrase their searches in natural language. This search is available to all BiggerPockets members, which sets it apart from the plugin's real estate deal calculators, where BiggerPockets Pro or an active free Pro trial is required.